**Q: Can I batch up approvals in Claude Managed Agents and send them once the agent stops, rather than reacting mid-stream?**

Don't defer them. Check the `evaluated_permission` field on each tool-use event as you read the stream. When its value is `ask`, the call needs confirmation, and your client must reply with a `user.tool_confirmation` event when that tool-use event arrives.

This covers every such event, so three calls marked `ask` all need to be answered. Holding them for later works against you: a call paused for confirmation waits indefinitely, and without async tools it blocks new messages to the session. Build the check into the event loop itself instead of into cleanup code that runs afterward.